**Metadata first, content on demand: how memory reads are shaped**

A memory store in Claude Managed Agents is a workspace-scoped collection of small text files, called memories, that persists across agent sessions. The feature is in public beta under the `agent-memory-2026-07-22` header, which the SDK sets automatically on memory store calls. Agents work with memories through a mounted directory. Your own application reaches them through the host-side methods under `client.beta.memory_stores.memories`, which exist for reviewing what a store holds, fixing bad entries, and seeding content out-of-band.

Reading splits into a survey and a fetch, and the two have opposite defaults. The survey, `list`, uses `view="basic"` unless told otherwise, so each item arrives as metadata with no text; `view="full"` adds `content`. The fetch, `retrieve`, starts from `view="full"`. For that reason `view` is mostly something you set on list endpoints.

Two parameters limit a survey. `depth` bounds how far the tree walk goes, and `path_prefix` confines it to part of the store. End the prefix with a slash: `"/notes/"` covers `/notes/a.md` and leaves out `/notes_backup/old.md`.

A listing mixes two kinds of entry, `Memory | MemoryPrefix`. An entry whose `type` is `"memory_prefix"` is a directory-like node in a hierarchical listing and carries only a `path`. An entry of type `"memory"` also has fields such as `content_size_bytes` and `content_sha256`. Branch on `type` before reading those fields.

In the Python SDK, with `store` an existing memory store and `memory_id` a `mem_...` ID:

```python
for m in client.beta.memory_stores.memories.list(store.id, path_prefix="/"):
    if m.type == "memory":
        print(m.path, m.content_size_bytes, m.content_sha256[:8])
    else:  # "memory_prefix"
        print(f"{m.path}/")

mem = client.beta.memory_stores.memories.retrieve(memory_id, memory_store_id=store.id)
print(mem.content)
```

The loop prints sizes and hashes without requesting any text. The last two lines fetch one memory by ID and read its text from `mem.content`.